**Q: With no usage caps on usage-based Claude Enterprise, how do I keep the bill predictable?**

Use spend limits. On a usage-based Claude Enterprise plan, admins can set them at two levels: the organization level and the individual user level. An organization-level limit applies to the organization's spending overall, while a user-level limit applies to one person. They matter because the Enterprise seat fee covers access only, and all usage across Claude, Claude Code, and Cowork is billed separately at standard API rates based on actual consumption. The plan itself has no per-seat usage limits, so spend limits are controls that your own admins choose to put in place.